**Explainer: how thinking and prefills interact in the Claude API**

A prefill is text in a final `assistant` message that Claude carries on from. Thinking is reasoning that appears in the response as a `thinking` block. The two affect each other at two moments: while a request still has a prefill, and after the prefill is removed.

**With a prefill, on Claude 4.5 and earlier models.** Consider a request to Claude Opus 4.5 that ends with the prefill `The answer is (` and turns on extended thinking by setting `thinking.type` to `enabled`. The API doesn't reject it. It treats thinking as off for that request, and the response contains no `thinking` block. Nothing fails, so the absent block is what a developer will notice.

**Without a prefill, on other models.** Models outside the Claude 4.5 and earlier group refuse a prefill with a 400 error. To get a one-letter multiple-choice answer from one of them, such as Claude Opus 5.5, remove the `assistant` message and ask in the system prompt (the `system` field) for only the answer's letter. Take the letter from the response's `text` block and use it as is, without attaching it to the former prefill.

Thinking now matters for the token limit. A prefilled version could set `max_tokens` to `1`, since one letter was the entire output. After the move, the limit must be high enough for the full response, and thinking tokens count toward `max_tokens` wherever thinking is always on or on by default. Claude Opus 5.5 belongs to the always-on group, and Claude Sonnet 5.5 to the on-by-default group.